Agent Skills are typically consulted only for tasks that need knowledge or capabilities beyond what the agent can handle alone. A simple one-step request like "read this PDF" may therefore not trigger a PDF skill, even when the skill's `description` matches perfectly, because the agent can do the job with basic tools. A well-written description can make the difference on tasks that involve specialized knowledge: an unfamiliar API, a domain-specific workflow, or an uncommon format.